A live coding assistant runs in fast mode for snappy replies. Its developer copies `speed: "fast"` onto each backup model for consistency and gets a 400 error from the Claude API, because one backup has no fast mode.

Server-side fallback, the beta that retries refused requests on models in the `fallbacks` list, treats explicit and inherited values differently. A value written on an entry must be valid for that entry's model, and an invalid value on a supported field is rejected with a 400.

When `speed: "fast"` sits only on the request and the fallback model doesn't support it, the attempt runs at standard speed. This holds for both `server-side-fallback-2026-07-01` and `server-side-fallback-2026-06-01`. The developer should delete `speed` from that entry and read `usage.speed` in the response to see which speed applied.